**Leaving notes for maintainers without spending context tokens**

A team may want to annotate its Claude Code instruction file for the people who maintain it while keeping those remarks out of Claude's context. Claude Code strips one kind of content from CLAUDE.md before injecting it: block-level HTML comments, written like `<!-- maintainer notes -->`. Don't count on the stripping inside a code block, where comments are kept. They also still show up if the file is opened directly with the Read tool.